Pinning a workload identity federation rule to your own tenant is mandatory in the Claude API when the identity issuer is one that many tenants share. A subject prefix like `repo:YOUR_ORG/...` satisfies it, as does an identity-bearing claim, or a CEL condition that refers to such a claim (`claims.repository_owner` is one). The requirement covers the well-known shared issuers, namely GitHub Actions, GitLab, Buildkite, Terraform Cloud and Google, and it is met through the rule's `match` object in the beta Update Federation Rule request.